# Worked example: checking `path` and `content` for an `anthropic_beta_bedrock_memory`

The Anthropic Terraform provider's `anthropic_beta_bedrock_memory` resource creates a text document in a memory store. Here is its documented example, which takes the store's ID from an `anthropic_beta_bedrock_memory_store` resource:

```terraform
resource "anthropic_beta_bedrock_memory" "example_beta_bedrock_memory" {
  memory_store_id = anthropic_beta_bedrock_memory_store.example_beta_bedrock_memory_store.id
  content         = "Prefers short answers, with dates in ISO 8601 format."
  path            = "/preferences/formatting.md"
}
```

**The path.** A valid path starts with `/` and has 1 to 20 segments, and no segment may be empty, `.` or `..`. The example has two segments, `preferences` and `formatting.md`, so it passes. Some variations show the rules at work:

- `preferences/formatting.md` is invalid because it lacks the leading `/`.
- `/preferences//formatting.md` is invalid because one segment is empty.
- `/preferences/../formatting.md` is invalid because `..` cannot be a segment.
- `/Preferences/formatting.md` is valid, but it is a different path, because paths are case-sensitive.

Further limits apply to the whole path. It must be in Unicode Normalization Form C and at most 1,024 bytes long. Control characters, format characters, and the line and paragraph separators U+2028 and U+2029 are not allowed.

**The content.** This argument is UTF-8 text with a maximum size of 100 kB, which is 102,400 bytes. The example's single sentence is far below that limit. The argument is required even when there is nothing to store, and `content = ""` creates an empty memory.